# `"drop_block"` over four requests

`"drop_block"` (for `thinking.block_binding.prefix_mismatch_behavior`, beta header `thinking-binding-controls-2026-08-01`) removes invalid thinking while leaving valid blocks alone. Take a preserved-thinking model such as `claude-opus-5-6` after a change that invalidates thinking blocks 1 and 2:

- Request 1, without the setting: 400 error.
- Request 2: blocks 1 and 2 dropped, block 3 is new.
- Request 3: 1 and 2 dropped, 3 kept, 4 is new.
- Request 4: 1 and 2 dropped, 3 and 4 kept, 5 is new.

The Claude API lists each block it dropped in the `input_transformations` array.